**What changed day to day for Zapier's head of product marketing once he started using Claude Cowork?**

Joe Stych, Zapier's Head of Product Marketing, told Anthropic that work once split among several groups now fits in one sitting: "I can query our product database, write messaging docs, and build landing pages in the same session." He said that combination used to mean coordinating across three different teams. Stych also hands first-draft homepage concepting to Claude Cowork, which lets him put multiple positioning directions in front of leadership in minutes instead of days. Previously, he said, design handoffs had to happen before anyone could even evaluate a direction.